Plan files saved from a run of the Anthropic Terraform provider (`anthropics/anthropic`) record the value of every variable that isn't ephemeral. Handle them as secrets, along with any state or plan artifacts in CI. For variables that feed write-only arguments, whose names end in `_wo` (such as `headers_wo`), declare the variable with `ephemeral = true` so that a saved plan doesn't record its value.